A platform engineer, Devon, has an agent on the Claude Agent SDK that calls a logging server whenever a user submits a prompt. Claude never calls that server directly, so none of its tools are in `allowedTools`. Devon wonders whether to add a dummy entry there just so the first turn gives the server time to connect.

No dummy entry is needed if the call goes through an `mcp_tool` hook, a hook that calls an MCP (Model Context Protocol) server. Such a hook names the server it calls when it is configured on a prompt-submission, tool-use, permission, subagent, task, elicitation, or worktree event. Devon's prompt-submission hook qualifies, so the logging server is a named server, and the first turn waits up to 2 seconds for a named server from a plugin or settings file. Before Claude Code v2.1.284, naming a server did not affect the first-turn wait.